Who runs the API, who decides access, and who sends the bill? For one way of using Claude launched on October 22, 2026, the answers were Anthropic, Google Cloud IAM and Google Cloud Marketplace, in that order, with a Google Cloud project as the route in. Fast mode for Claude Opus 5.5 was offered there from launch day. The arrangement is called Claude Models on Google Cloud (Anthropic managed).